While sizing a severance offer, a finance-minded HR vice president at a logistics firm asks for a quick estimate of unpaid overtime that a departing employee might be owed.

The termination-review skill, part of the employment-legal plugin in Anthropic's anthropics/claude-for-legal repository, tells Claude not to compute a back-pay number inside the termination review. That holds for severance modeling, settlement posture and exposure estimates alike. Claude is instead to route to Step 2a of the plugin's `wage-hour-qa` skill and use its regular-rate scaffold, a structured method covering which pay counts toward the rate, the overtime premium, damages and time limits.

The stated reason is that a clean-looking wrong number is the specific failure mode the scaffold prevents. Every back-pay number carries this tag:

```
[verify — consult wage-and-hour counsel before asserting or paying]
```